Portal registration, one of the compliance mechanics in the go/no-go reference of the grant-rfp-writer skill, is singled out as the most dangerous item on that list. The reference, part of Anthropic's Small Business plugin, says registration kills more finished proposals than anything else among the compliance items. Its reason is timing: SAM.gov and several agency systems take days to weeks to register a bidder.